Marcus, a deal manager, is about to forward the latest closing status report to the seller's team and to several business unit heads so that everyone sees the same open items.

The report itself tells him to check first. In Anthropic's claude-for-legal corporate-legal plugin, the closing-checklist skill's Mode 4 status report opens with a work-product header, which differs by the user's role, followed by a notice. The notice says the report is derived from the purchase agreement, diligence findings and internal deal records, and that it inherits their privilege and confidentiality status.

It then warns that "distribution beyond the privilege circle (counterparty, broader business teams) can waive privilege," and ends with an instruction: "Confirm the distribution list before sending." Both groups on Marcus's list are the ones the notice names, so he should confirm his recipients before the report goes out.